**A listing agent gets a new version of its own**

A listing agent is a Claude Managed Agents (beta) agent that names other agents in its list, and it keeps the old version of a listed agent after that agent's model changes. Pointing the list at the new version is an update, so the listing agent receives a new version too. Whatever refers to the listing agent then lags behind: its version pins, its scheduled deployments, and any agents that list it in turn. Move each of them, and repeat for every agent updated along the way.